# How to Test File Loading and Inline Bash in a Claude Code Slash Command

These steps follow the testing-strategies reference of the command-development skill in the plugin-dev plugin (anthropics/claude-plugins-official). Lines that begin with `>` are typed inside Claude Code, and the rest are shell commands.

**Part one: files.** Level 5, File Reference Testing, has four goals. The @ syntax for referencing a file must load its contents, missing files must be handled, large files must be handled appropriately, and multiple references must work.

1. Create two small text files and a 100 MB binary file.
2. Run the command on one file and verify that the content is read.
3. Point it at a file that does not exist and verify graceful error handling.
4. Pass two files and verify that both are processed.
5. Pass the large file and look for reasonable behavior, which may be truncating or warning.
6. Delete the test files.

```bash
echo "Test content" > /tmp/test-file.txt
echo "Second file" > /tmp/test-file-2.txt
> /my-command /tmp/test-file.txt
> /my-command /tmp/nonexistent.txt
> /my-command /tmp/test-file.txt /tmp/test-file-2.txt
dd if=/dev/zero of=/tmp/large-file.bin bs=1M count=100
> /my-command /tmp/large-file.bin
rm /tmp/test-file*.txt /tmp/large-file.bin
```

**Part two: inline bash.** The `` !` `` syntax runs a shell command inside a slash command. To exercise it, write a small sample command whose `allowed-tools` frontmatter lists `echo` and `date`:

```bash
cat > .claude/commands/test-bash.md << 'EOF'
---
description: Test bash execution
allowed-tools: Bash(echo:*), Bash(date:*)
---

Current date: !`date`
Test output: !`echo "Hello from bash"`

Analysis of output above...
EOF
```

Invoke `/test-bash`, then confirm that the date appears correctly, that the echo output appears, and that the debug logs contain no errors.